**`CLAUDE_CODE_EXPERIMENTAL_AGENT_TEAMS`**

`CLAUDE_CODE_EXPERIMENTAL_AGENT_TEAMS` is the environment variable that enables agent teams in Claude Code, an experimental feature in which a lead session coordinates multiple teammate instances. The value that turns the feature on is `1`. Set it in your shell environment, or put it in the `env` block of settings.json:

```json
{
  "env": {
    "CLAUDE_CODE_EXPERIMENTAL_AGENT_TEAMS": "1"
  }
}
```

Without this setting, agent teams remain disabled.